**Q: We attached our encryption key to a Claude Platform workspace as a trial. I assumed we could just flip data retention off again afterward. How do we do that?**

You can't do it in that workspace. Once a customer-managed encryption key (CMEK) is attached to a Claude Platform workspace, data retention can't be turned off for it. The way back to a workspace that doesn't retain data has two steps: create a new workspace, then move your traffic to it. For any future trial, choose the workspace with this in mind before you attach the key, since the retention setting stays on from then on.